Making a Zoom chatbot answer with model-generated text takes two steps once a `bot_notification` webhook event arrives: send the user's words, held in `cmd`, to the model, then post the result back using the payload's `toJid` and `accountId`. The `build-zoom-team-chat-app` skill, part of the partner-built Zoom plugin in Anthropic's knowledge-work-plugins repository, presents this as its LLM integration pattern.

```javascript
const { toJid, cmd, accountId } = payload;
const llmResponse = await callClaude(cmd);
await sendChatbotMessage(toJid, accountId, {
  body: [{ type: 'message', text: llmResponse }]
});
```